Any future packed format for Agent Skills over the Model Context Protocol (MCP) would have to expand to precisely the files listed in the skill entry's `resources` field. It would need to stay a pure optimization, never the only route to a skill, and it would need a limit on the danger hosts face when unpacking. A possible restriction is a format that bans symlinks and non-regular entries and declares its uncompressed size. SEP-2640, the Skills Extension created 2026-04-23, records these points for reviving archive distribution, which it removed.